Last week Bea cleaned up her laptop and ran `ant auth logout --profile other-ws`. Today a command for her garden-planning app, `ant --profile other-ws models list`, fails even though `ANTHROPIC_API_KEY` is exported in the same shell.

The latest version of the `ant` CLI fails API requests when `--profile` names a signed-out profile that holds no federation settings (the configuration for Workload Identity Federation, the non-interactive authentication meant for CI, servers, and containers). The rule applies unless a key or token is piped to the command. Her exported key cannot fill the gap, because `--profile` makes requests ignore `ANTHROPIC_API_KEY` and `ANTHROPIC_AUTH_TOKEN`.

A profile keeps its organization and workspace after logout, so she signs in under it again:

```bash
ant auth login --profile other-ws
ant --profile other-ws models list
```

That sign-in also makes `other-ws` the active profile.